**Are there any hidden costs left out of the 32% saving that Anthropic reports for Claude Haiku 5.5 coding subagents?**

One omission changes the number. In that 134-task measurement on Claude Managed Agents, no agent used the platform's built-in tools. Each had two custom tools instead, a shell and a file editor, running in the attempt's own sandbox. Calls to them went through an extra check that belonged to the evaluation's safety setup, and the reported costs leave that check out. Counting it, Claude Opus 5.5 at `medium` with Claude Haiku 5.5 subagents and the delegation prompt saved 27% (interval 25% to 30%) against Claude Opus 5.5 alone at `medium`, rather than 32%. Session runtime is also excluded from the costs.